An earlier bucket remains readable after a self-hosted Claude Managed Agents server changes its Files API file store, the bucket or directory that holds file contents. The condition is that the server still has access to that bucket. Files stay in the store where they were first saved, so the bucket itself has to be kept too. The self-hosted Files API is in preview.